Claude Opus 4.5 and Claude Haiku 4.5 have interleaved thinking (reasoning between tool calls) in beta on the Messages API. For these two models a request must combine two things: extended thinking, which is deprecated, and the beta header `interleaved-thinking-2025-05-14`. Neither model interleaves without both. Platform coverage also differs between them. The Claude API carries the beta for the pair, whereas Amazon Bedrock, as distinct from bedrock-runtime, carries it for Claude Haiku 4.5 alone.